Varsha Mahadevan, Senior Engineering Manager at Coinbase, described the company's AI vision in Anthropic's case study: "Our vision is two-fold: AI support for every customer and employee." Mahadevan said that AI frees up hours each week for employees across various roles, and added that Coinbase thinks Claude will help it build solutions for different customer segments and bring a billion customers to the crypto economy.